`gke.dns` and `gke.sandboxAPIVersion` are GKE settings of the `cma-sandboxes` Helm chart for Claude Managed Agents sandboxes. `gke.dns` describes how the cluster serves DNS, works alongside `gke.kubeDnsUpstreamIP`, and is `kubeDns` unless you change it. `gke.sandboxAPIVersion` selects the API version of Agent Sandbox, the controller that manages the sandbox pods. It is `auto` unless you name `v1alpha1` or `v1beta1`.